Billing for Claude in Microsoft Foundry involves three Azure-side pieces. The Azure Marketplace is the channel through which a customer pays for Claude usage. Claude Consumption Units are the unit in which that usage is billed. The customer's Azure subscription is where costs are managed. This billing arrangement covers both deployment types in which Claude is available in Foundry resources, Global Standard and US Data Zone Standard.